**We run our own workers with self-hosted Claude Managed Agents. Could agents have seen any of our keys on earlier releases?**

They could in two cases, and you can fix both before upgrading.

If a worker of your own has the server API key in an environment variable, agents can read it. Take the key out of the worker first. Then replace it, using the same procedure as for the sample server API key, and replace your environment keys too.

If your workers use the `srt` sandboxing script, sandbox code could read the environment key. Set up the script and its policy again from the documentation in the new release's archive, and then replace the environment key.

An exposed key stays valid until it's replaced.